During day-long refactors of a billing service, Marguerite feels that Claude Code lets the conversation grow too large before compacting it, and she would like that step to happen sooner.

The environment variable `CLAUDE_AUTOCOMPACT_PCT_OVERRIDE` moves the trigger. It takes a percentage from 1 to 100 of the auto-compact window, and auto-compaction starts at that point. She adds it under `env` in `~/.claude/settings.json`:

```json
{
  "env": {
    "CLAUDE_AUTOCOMPACT_PCT_OVERRIDE": "60"
  }
}
```

Lower values compact earlier in the window. Higher values stop at the window's default threshold, so the variable can't postpone compaction past it. Main conversations and subagents both follow the value.

Two conditions matter. The variable applies only in sessions that compact before the model's context limit. On native 1M models outside cloud sessions, it also makes the default window 1M.